**Error codes added to the Anthropic C# SDK in late November 2026**

Cost report size limits received error codes in the Anthropic C# SDK on 2026-11-30, in release 13.15.0. Workspace updates gained a code in that release as well, `user_profile_cleared`, and the Admin API gained `api_key_requester_unconfirmed`. Ten days before, on 2026-11-20, release 13.12.0 had brought a code about oversized image dimensions, spelled `image_dimensions_too_large`.